**After updating, Claude Code asks my permission for some `rm` commands that used to go through, and an unattended run had one rejected outright. Is something broken?**

Nothing is broken, as this was a listed change in Claude Code 2.1.330, released November 20, 2026. That version made more `rm` commands ask for approval when they are aimed at one of these places:

- the root
- the home folder
- a top-level folder
- the working folder

When you are present, you get the approval prompt and can answer it. Where nobody can answer, Claude Code refuses such commands. That accounts for your unattended run: the deletion needed approval, no one was there to give it, and so it was refused.